# Field reference: where spend and caps appear in Claude Enterprise responses

Three kinds of record carry a member's money figures. The Spend Limits API (Claude Enterprise organizations only) returns two of them, and the Usage and Cost Analytics API returns the other.

| Record | Member identified by | Money fields |
| --- | --- | --- |
| Cost row grouped by actor | `group.actor.user_id`, `group.actor.email_address` | `cost.amount`, `cost.currency` |
| Effective spend limit row | `scope.user_id` when `scope.type` is `"user"` | `amount`, `period_to_date_spend` |
| Pending increase request | `actor.user_id` | `amount` and `period_to_date_spend` inside `spend_summary` |

**Cost rows.** In the Python SDK, `client.beta.organization.analytics.cost.list(starting_at=..., actor_types=["user_actor"], group_by=["actor"], limit=1000)` gives each member a single row, and the default order puts the biggest spender first. `cost.amount` is spend, counted in minor units of that row's `cost.currency`.

**Effective limit rows.** `GET /v1/organizations/spend_limits/effective` reports the limit that applies to a member. Here `amount` is the cap, not spend. Two values are special. `null` means the member is unlimited. `"0"` means included usage only, and a search for members near their cap should treat it as already at-limit.

**Pending requests.** When a member asks for a higher limit, the request includes a live `spend_summary` with the current effective cap and the spend so far in the period. A reviewer can decide from the request alone, without a second call.

**Rules common to both APIs.** Monetary values are decimal strings in minor units such as cents, so `"75000"` in USD is $750.00. Lists paginate with an opaque cursor. To cover the whole organization, set `limit` explicitly and continue through the last page.